**Worked example: matching agency tasks to Lindo AI tools in Claude**

Suppose someone at an agency uses the Lindo AI extension, which is listed as a plugin in the Claude marketplace. According to that listing, the extension lets users create websites, pages and blog posts using AI directly from Claude. It also lets them manage clients, assign websites, generate magic login links and allocate credits without leaving the conversation. This example pairs a day's tasks with the extension's tools, the named actions that it offers in Claude. The order of the tasks is illustrative.

**Morning: content work.** The agency wants a new website with an extra page and a blog post.

- The new website corresponds to `create_website`.
- An additional page corresponds to `create_page`.
- A blog post involves two tools, `create_blog` and `publish_blog`.
- A look at the websites corresponds to `list_websites`.

These five tools make up the extension's group for websites, pages and blog posts.

**Afternoon: client work.** The agency now turns to the client that the website is for, and stays in the same Claude conversation.

- Adding the client corresponds to `create_client`, and reviewing clients corresponds to `list_clients`.
- Assigning the website is the job of `assign_website`.
- A magic login link comes from `generate_magic_link`.
- Credits are allocated with `allocate_credits`.

This second group of five covers the administrative abilities that the Lindo AI listing names: client management, website assignment, magic login links and credit allocation.